**Is there anything in the Claude marketplace that can help me find a doctor? I just moved and have no idea where to start.**

Yes, the Claude marketplace lists a plugin called Vital Care Finder, at claude.com/marketplace/plugins/vital-care-finder. It finds and compares US doctors by four criteria: specialty, medical need, location, and insurance plan. Its listing says it helps people find both primary care and specialist care across the United States, so it applies whether you want a regular doctor in your new area or a specialist for a particular problem. The listing describes its coverage in terms of US doctors, so it fits your situation if your move was to somewhere in the United States.